A coding agent asked to fix a bug in a script needs that script available in its session. With Claude Managed Agents (beta) and the Anthropic C# SDK, the developer uploads the file first, keeps the result in a variable such as `meta`, and mounts it when starting the session. The mount is one more property in the `client.Beta.Sessions.Create` call, named `Resources`, which carries the file's ID inside a `BetaManagedAgentsFileResourceParams`:

```csharp
Resources = [new BetaManagedAgentsFileResourceParams { FileID = meta.ID }],
```